**Q: New to this, sorry. When I read a Claude Tag Slack channel through Terraform, I can see its settings, but how do I tell whether a value was set on the channel or somewhere higher up?**

A: The `anthropic_beta_claude_tag_slack_channels` data source in the Anthropic Terraform provider gives every item a read-only `sources` block for this purpose. Values can be set at several settings levels, such as the channel or the workspace, and `sources` says which level each value in the item's `settings` block comes from. It has six members, one per setting: `enabled`, `environment_id`, `guest_policy`, `instructions`, `model` and `reply_mode`. To see what applies in the channel once the levels above it are counted, set `include_inherited` to `true`; every member of `sources` then names the level a value comes from.